Before every review, Daniel, an open-source maintainer, copies the description, changed files and check results of a pull request into Claude Code by hand. He would prefer to type a number and have all of that fetched.

The sequential workflow example in `advanced-workflows.md`, a reference of the plugin-dev plugin's command-development skill, is a PR review slash command that does this. Its frontmatter, the YAML block at the top, hints that the argument is a PR number and allows `gh` commands plus Read and Grep:

```markdown
---
description: Complete PR review workflow
argument-hint: [pr-number]
allowed-tools: Bash(gh:*), Read, Grep
---
```

The body pulls context inline, with `$1` standing for the number Daniel types:

```markdown
!`gh pr view $1 --json title,body,author,files`
Files changed: !`gh pr diff $1 --name-only`
Test status: !`gh pr checks $1`
```

These lines supply the PR details, the changed file names and the check status.